**Claude Code won't start after I signed in to my org. We use an LLM gateway with Entra broker sign-in. Why?**

This is expected when your organization's gateway or Amazon Bedrock proxy connection uses the `broker` sign-in flow and **Allow Claude Code to sign in with the browser instead of the Entra broker** is off. The broker is the operating system's Microsoft sign-in component, and Claude Code in the terminal can't use it, so it can't use the gateway or proxy. Once a developer has signed in to the organization, Claude Code doesn't start unless that developer's computer sets a provider itself. An administrator who manages Claude Code from the Enterprise Admin Console can turn the switch on to permit browser sign-in.